**Default values of the Anthropic SDK's OpenTelemetry options**

Each OpenTelemetry option in the Anthropic SDK has a default. The table uses the Python names.

| Option | Default |
| --- | --- |
| `open_telemetry` (emit spans) | On |
| `propagation` (send trace context and baggage headers; the option is absent from C#) | On |
| `traces.content_mode` | `metadata_only` |
| `traces.max_content_bytes` (content limit per span) | 0.75 MB |
| `conversation_id` | None |
| `tracer_provider` | The one your application registered |

A tracer provider is the OpenTelemetry object that creates spans and passes them to your exporter.